The missing-facts-check skill comes with Create Listing for Etsy, a Claude marketplace plugin. It checks which facts an Etsy listing still needs before it can be saved as a draft, and it asks only for those. The skill is used when a seller asks what is missing, what Etsy requires or why a draft could not be created.